**Activity with no employee behind it**

Reviewing her organization's Claude activity, a helpdesk lead sees entries that match nobody on staff and wonders where they came from. The `actor` object in records from the Claude Compliance API's `GET /v1/compliance/activities` explains them through its `type`.

`system_actor` means automated background processing by Anthropic systems, with no user or customer credential involved. Its optional `service` field names the process when that is known. `agent_actor` is an agent acting under its own identity instead of a user's, identified by an `agent_id` such as "cagt_01HX...". `anthropic_actor` comes with an optional `email_address`. `scim_directory_sync_actor` carries `directory_id`, `workos_event_id` and an optional `idp_connection_type`.

She reads the type first and then the fields that belong to it. The `actor_ids[]` filter will not isolate agents, since it currently supports only `user_...` IDs.